**Q: How much of my Salesforce org does the crm-autopilot skill in Anthropic's small-business plugin actually touch?**

Only a defined list of objects and fields. The `crm-autopilot` skill, part of the small-business plugin in the GitHub repository anthropics/knowledge-work-plugins, has a reference file called `salesforce-fields.md` that names every Salesforce object and field the skill reads and writes. Those listed fields are in scope, and everything else in the org is left alone.

The names in that file come from two places: Salesforce's standard-object API names and the Headless 360 tool contract that Salesforce published. Headless 360 is the server through which the skill reaches Salesforce. The file does not have the final word on operation names, because any operation name returned by the server's `discover` tool overrides it.